**What else `web_fetch` and `web_search` accept in `configs`**

In Claude Managed Agents (beta), `web_fetch` and `web_search` are two of the built-in tools in `agent_toolset_20260401`. Like every tool in that set, each can have an entry in the toolset's `configs` array that turns it on or off. These two entries take extra settings as well: domain lists, a cap on fetched content, and a search location. With them you decide which sites the web tools can reach, keep fetched content within a limit, and localize search results. Neither web tool is available on Amazon Bedrock.